Order matters when wiring up Claude Managed Agents (beta): no session can be created until there is a saved configuration for it to reference. That configuration is the agent, and producing it is step one of every flow. The two requests therefore always run in this sequence:

```
POST /v1/agents      # CreateAgent
POST /v1/sessions    # CreateSession
```

Raw HTTP callers send `anthropic-beta: managed-agents-2026-04-01` on each, along with `anthropic-version` and an API key. The operation that satisfies the prerequisite is named CreateAgent.